**Q: Post-quantum migration: what order do we do things in?**

Inventory comes first. Michael Moore, Anthropic's Cybersecurity Lead, recommends beginning a post-quantum cryptography (PQC) migration by finding out where your organization uses cryptography, looking across three areas: applications, infrastructure, and suppliers. With that list in hand, you assess the risk, then prioritize, and then make changes. Moore laid out this sequence in "Seven security projects for defenders to start now," published December 18, 2026. In the same article he says the inventory should cover both key exchange and signatures, and that the migration should have a named owner from the start.